**Q: My TypeScript project uses ES modules, and I need to read a file from disk before sending it to Claude. What's the right way to point at it?**

That depends on what the path should be relative to. ES modules (ESM) have no `__dirname` or `__filename`, so code that reads local files for the Claude API uses one of two approaches.

For a path relative to the current working directory (cwd), the directory the process runs in, pass the bare relative path:

```typescript
fs.readFileSync("./sample.png");
```

For a path relative to the script's own location, compute its directory from `import.meta.url` and join the filename onto it:

```typescript
const here = path.dirname(fileURLToPath(import.meta.url));
fs.readFileSync(path.join(here, "sample.png"));
```

Choose the second form when the file lives beside the script and the script may be launched from another directory.